# The mcp-builder Skill: Purpose, Standard of Quality and Workflow

Skills are folders of instructions, scripts and resources that Claude loads dynamically to improve performance on specialized tasks. One of them, mcp-builder, lives at `skills/mcp-builder/SKILL.md` in Anthropic's `anthropics/skills` repository on GitHub. It is a guide for creating high-quality MCP (Model Context Protocol) servers, which let large language models (LLMs) interact with external services through well-designed tools. Its description says to use it when building MCP servers that integrate external APIs or services, whether in Python (FastMCP) or Node/TypeScript (MCP SDK).

The guide states its standard in one sentence: "The quality of an MCP server is measured by how well it enables LLMs to accomplish real-world tasks."

Creating a server, in this skill's workflow, takes four main phases: Deep Research and Planning, Implementation, Review and Test, and Create Evaluations. The first phase has four steps of its own:

1. Understand modern MCP design.
2. Study the MCP protocol documentation.
3. Study the framework documentation.
4. Plan the implementation.

Although both Python and TypeScript are covered, the third step names TypeScript as the recommended language. The skill credits it with high-quality SDK support and good compatibility in many execution environments, giving MCPB as an example. It also claims that AI models are good at generating TypeScript code, and that they benefit from the language's broad usage, static typing and good linting tools.